# Decision guide: reading the baseline-versus-single comparison in single-agent-loop-kit

The last part of the support-desk runbook in Anthropic's `single-agent-loop-kit` repository compares two runs of one eval for Tamberwick Home, a fictional appliance retailer. The variant `baseline` is the original agent in `app/`, where a router sits in front of six subagents. The variant `single` is the finished design in `single_loop/`, which is what the agent looks like once the whole migration plan is done: a single loop with one skill and eight tools, plus one subagent called as a tool and one handoff. The script `compare.py` prints the comparison of the two.

**If you want a cost figure for each task,** supply your model's prices. The runbook says to add `--price-in` and `--price-out`, both expressed as dollars per million tokens. The prices have to be those of the model you ran, and the runbook notes elsewhere that prices differ by model, which is why its token estimates are not turned into money.

**If the numbers differ from what you expected,** accept them as printed. The runbook treats the comparison's output as the result, whatever it turns out to be.

**If the single loop loses a task,** hold off on a verdict and read the trace for that task first. Traces for the `single` variant are in this directory:

```text
.claude/hillclimb/support-desk/single/traces/
```

**If you only ran the offline stand-in model** (`KIT_MODEL=fake`), remember that it follows keyword rules written for the app as it ships. It cannot choose a tool or route that a change adds, so after a change an offline run only shows that the old paths still work.